**Session stopped mid-task. How do I find what it wants from me?**

*My Claude Managed Agents session (beta) quit making progress, and I suspect it's blocked on my side. How do I confirm that without paging through hundreds of events?*

Fetch one event, the newest idle one. List the session's events with these parameters:

```
types = session.status_idle
order = desc
limit = 1
```

Descending order puts the most recent `session.status_idle` event first, and the limit drops the rest. Then read its `stop_reason`. A `stop_reason.type` of `requires_action` confirms your suspicion: the session is waiting on you. The IDs in `stop_reason.event_ids` identify the events it is waiting on, so those are the ones to answer.